Before requesting a trial, a technical program manager named Sofia draws up an inventory of where her department's knowledge lives: GitLab for code, Microsoft Teams for discussion, Jira for tickets, Confluence for documentation and Datadog for production data. She needs to check whether a context tool for coding agents can reach them all. The Unblocked plugin on the Claude marketplace names its connections: GitHub, GitLab, Slack, Microsoft Teams, Jira, Linear, Confluence, Notion, Google Drive, Sentry and Datadog, followed by "and more." All five of Sofia's systems are on that list. The breadth follows from Unblocked's stated purpose, which is to connect context scattered across code, messaging platforms, issue trackers, documentation, and product and production data so that agents understand more than the code.